**`base64` and `not_sent` content types in Inference hooks**

`base64` and `not_sent` are the two values of `file.content.type` in a file frame, which Inference hooks (Claude Enterprise only) sends to an AI security server for uploads covered by a beta file check. With `base64`, `data` holds the whole file as the upload route received it, encoded per RFC 4648 section 4 with padding. With `not_sent`, `reason` says why: `not_supported` when the upload route doesn't send content, `not_enabled` when the organization hasn't turned content on, and `null` when neither fits.

```json
{ "type": "not_sent", "reason": "not_enabled" }
```